The design mistakes in the CLAUDE.md guide of anthropics/anthropic-sdk-python include three habits to avoid. A parameter that does nothing on one path should not be exposed there, because callers will assume that it works. A defensive copy is kept only when the contributor can name the mutation it prevents, and that is pinned with a test. The subclass is not passed into `super().__init__()`; to learn which members a subclass overrode, the base implementations are marked with a small decorator or a private attribute, and the code filters on that mark.